**Tracking down storage left by unarchived, deleted sessions**

To learn which deleted sessions of self-hosted Claude Managed Agents may still occupy a volume on Kubernetes, start with the last six minutes of dispatcher output, which covers its 5-minute logging cycle. Matching lines give each ID following `session_id`:

```bash
kubectl -n cma logs deployment/cma-dispatcher --since=6m \
  | grep "could not check the claim's session" | grep "403 Forbidden"
```

A session that shows up neither now nor 5 minutes later can be looked up by label. An empty list confirms that its volume no longer exists. The resource is `sandboxes` on GKE and `sandboxclaims` elsewhere:

```bash
kubectl -n cma get sandboxes -l anthropic.com/session-id=<session-id>
```